**Eight tools for artist data in Claude**

Artist data is spread over eight tools in one music plugin for Claude. Two are named for an artist's tracks: `get_artist_tracks` and `get_artist_top_tracks_by_channel`. One is named for Spotify playlists, `get_artist_spotify_playlists`. The remaining five are `get_artist_audience`, `get_artist_chart`, `get_artist_details`, `get_artist_events` and `get_artist_metrics`. These tool names appear on the Claude marketplace page on claude.com for the Viberate music data plugin.